Which ID should a model call carry when you meter usage on a self-hosted Claude Managed Agents server? To count by call, session, or environment, use `{ from: request_id }`, `{ from: session_id }`, or `{ from: environment_id }`. To count by agent, use `{ from: agent_id }`, which reports the session's agent for subagent calls too. Each of these is written as the value of a header in `inference.headers`, the map of request headers sent with all model calls.